In Rafael's trip-planning app, Claude sometimes puts clarifying questions to the traveler through the `AskUserQuestion` tool. Travelers often answer one question and skip another. His workaround fills the gap with the made-up reply "no preference", which the traveler never said.

The Agent SDK has a proper marker for this case: an application can mark a skipped `AskUserQuestion` question with `unanswered`. Support is signalled by the `ask_user_question_unanswered_v1` capability, which Claude Code advertises in v2.1.312 or later. In the TypeScript Agent SDK, Rafael looks for it in the `capabilities` array of `SDKSystemMessage`, the initialization message that names the protocol behaviors the CLI implements:

```typescript
if (message.type === "system" && message.subtype === "init") {
  const canMarkSkipped =
    message.capabilities?.includes("ask_user_question_unanswered_v1") ?? false;
}
```

He uses `unanswered` for skipped questions only when the capability is listed.